A developer at a textile manufacturer on Claude Enterprise is ready to build an activity report but lacks the rights to switch on recording. He needs to address his request to the right person and include the right link.

The request is to enable the Compliance API, and the answer turns on one question: is the parent organization enrolled in Centralized Management?

- **Not enrolled:** the primary owner enables it on the API settings page in claude.ai, `claude.ai/admin-settings/api-access`, found as **API** under **Organization settings**.
- **Enrolled:** a parent organization owner enables it on the API keys page of admin.claude.com, `admin.claude.com/api-keys`, instead.

In both cases enablement happens at the parent organization, the one that centralizes identity, SSO and SCIM. It then cascades to all linked claude.ai and Claude Console organizations, so one request covers the whole tenant.